**Four ways forward after a sparse legal search**

A lawyer whose research tool has found little on a regime or precedent is offered four choices. The query can be broadened, or a different research tool can be tried. A web search is the third choice, with results tagged `[web search — verify]` that should be checked against the issuing authority before anyone relies on them. The fourth is to flag the point as unverified and stop. Before listing these, Claude is told to state how many results came back and from which tool. The procedure belongs to feature-risk-assessment, a skill in Anthropic's claude-for-legal product-legal plugin.